Actual output still reaches the morning production meeting when a plant's planning export is missing, but the comparison with plan does not, since it cannot be computed. The report gives the actual figures along with a statement that plan comparison was unavailable. Anthropic's Claude for Manufacturing plugin sets this behaviour for Claude in its `daily-production-report` skill.